To recap a sales demo and list its next steps, Claude does not have to go through the full transcript of the recording. An AI summary of the call already exists, and that summary is what Claude reads when a user asks what happened. This behaviour belongs to the Claap plugin in the Claude marketplace, which connects Claude to the calls that Claap has recorded.